# Code review: parsing Claude Academy enrollments in Python

The function under review formats one `AcademyEnrollment` object from the Claude API's List Academy Enrollments endpoint (`GET /v1/organizations/academy/enrollments`, Claude Enterprise organizations only, and unavailable with HIPAA readiness enabled).

```python
def row(e):
    done = e["status"]["type"] not in ("enrolled", "in_progress")
    return (e["actor"]["email_address"].lower(),
            e["course_title"].strip(),
            e["status"]["completed_at"][:10] if done else "")
```

**Completion is tested backwards.** There are four status types: `enrolled`, `in_progress` (a lesson has been started), `completed` and `withdrawn`. This code counts a member who withdrew as finished. It would do the same for any unfamiliar type, which should be treated as not completed. Compare against `"completed"` directly.

**`completed_at` can be null.** The field sits inside the status object of a `completed` enrollment and holds an RFC 3339 timestamp, but it is null when the date is not known. Slicing it then raises an error.

**The actor's type goes unchecked.** `actor` names the member, and other actor types can be added, so read `type` first. A `user_actor` has a `user_id` with the `user_` prefix and an `email_address` that is null when the member has no verified email.

**The title is not guaranteed.** `course_title`, the current English title, becomes null when the course is no longer offered to the organization. Fall back to `course_id`, the `acco_` identifier.

```python
def row(e):
    actor, status = e["actor"], e["status"]
    who = "unknown actor"
    if actor["type"] == "user_actor":
        who = actor["email_address"] or actor["user_id"]
    course = e["course_title"] or e["course_id"]
    if status["type"] != "completed":
        return (who, course, "")
    return (who, course, status["completed_at"] or "date unknown")
```